For its primary accent, the Arctic Frost theme in Anthropic's theme-factory skill specifies the hex value `#4a6fa5`, which the theme names Steel Blue. Metallic accent elements get a separate value, `#c0c0c0`, which goes by the name Silver. Both assignments appear in the color palette of `skills/theme-factory/themes/arctic-frost.md`, a file in the anthropics/skills repository on GitHub.